Practitioners in astronomy, biology, chemistry, earth and climate science, engineering, and physics may each have requirements for the Model Context Protocol (MCP), and some of those needs come up again from one field to another. Gathering the requirements and spotting the recurring ones is an in-scope activity, named "Cross-domain use-case determination", of the MCP Scientific Computing Interest Group.